**Q: New to Claude Code here. What do people actually use artifacts for?**

Artifacts are live, interactive pages that Claude Code publishes from a session to claude.ai (on Pro, Max, Ultra, Team, and Enterprise plans, with further requirements). Typical requests include these:

* Guiding a reviewer through a pull request using annotated diffs.
* Turning data the session has already pulled into a dashboard.
* Placing several design or implementation options next to each other.
* Maintaining an investigation timeline that fills in while a long task runs.
* Giving a teammate a link rather than pasting output into Slack.
* Publishing a status board that fetches fresh data through MCP connectors every time someone opens it.

An artifact stays private until you share it, so share it before sending that link.